Suppose a Model Context Protocol (MCP) client on version 2026-07-28 cares about two events: changes to the server's tool list, and updates to one project configuration file. One `subscriptions/listen` request covers both. The client sets a boolean for the tool list and puts the file's URI in an array, producing this `SubscriptionFilter` as the value of `notifications`:

```json
"notifications": { "toolsListChanged": true, "resourceSubscriptions": ["file:///project/config.json"] }
```